**Tool search reads four kinds of text**

Tool search in the Claude API, offered on Claude 4.5 and later models, compares Claude's search against four parts of each tool definition: the tool's name, its description, its argument names and its argument descriptions. The scope is identical for the regex variant (`tool_search_tool_regex_20251119`) and the BM25 variant (`tool_search_tool_bm25_20251119`). A tool named `search_files` with an argument called `file_types` is therefore searchable through that argument name and not only through its own name.